**`next_page` in List Events (Amazon Bedrock)**

`GET /anthropic/v1/sessions/{session_id}/events` is the List Events endpoint of Claude Managed Agents on Amazon Bedrock (beta). It returns a `data` array of session events and `next_page`, an opaque cursor that starts with `page_`. Passing that cursor as the `page` query parameter fetches the next page. The response omits `next_page` when there are no more results. A shortened response looks like this:

```json
{
  "data": [
    {
      "id": "sevt_011CZkZGPp1iBcp4kaQSihUm",
      "type": "user.message",
      "processed_at": "2026-03-15T10:00:00Z"
    }
  ],
  "next_page": "page_N"
}
```